**Q: If Claude for Manufacturing can't get a part's standard cost out of M3, will it just show up as zero?**

No, the plugin's rule for this input is "Never zero". Standard cost is not available from Infor M3 in Claude for Manufacturing because the skills do not call `MMS200MI_GetItmPrice`.

The fallback runs in order. First comes the last purchase price from `PPS200MI_LstLine`, the M3 purchase order line call. After that comes an export or a supplied cost. The figure is labelled with its source, and the skill is told to say in its output that this input fell back and why.